**Script sets a channel's model setting at 9:00, a teammate edits the same setting in Slack at 9:30. Which one sticks?**

The 9:30 edit sticks. Settings for Claude Tag, which is Claude working as a teammate in Slack, can be changed from three places: the Claude Tag API (beta, Claude Enterprise only), claude.ai, and Slack. None of them outranks the others. When the same setting is changed more than once, the later change wins, wherever it was made.

The rule works in both directions: if your script writes that setting again at 10:00, its value replaces your teammate's. To stop most manual changes from overriding what the API wrote, use Claude Tag read-only mode.